Under 200 lines is the length Anthropic recommends for the file that gives Claude Code an overview of a codebase or an index to other files. Anthropic also wants someone to own that file and edits to it reviewed the way code is. The writing inside follows ordinary prompt practice, meaning explicit instructions, reasons given for constraints, and examples shown. The file these recommendations concern is CLAUDE.md.